**First model upgrade I've ever handled. We're on Claude Opus 4.6, and I've been told to try 4.7. What should I read first, and will the rate change?**

Read the migration guides before upgrading. Claude Opus 4.7 came with an updated tokenizer and with API breaking changes versus Claude Opus 4.6, so code that works on 4.6 needs a review before you switch.

The rate stayed the same. Claude Opus 4.7 launched on April 16, 2026, at $5 / $25 USD per MTok (million tokens), matching Claude Opus 4.6. At that launch, Anthropic described it as its most capable model for complex reasoning and agentic coding.